While creating a Claude Managed Agents webhook endpoint in the Console, you see a value starting with `whsec_` that will not be displayed again. Save it right then, because your handler needs it to check that incoming deliveries were signed by Anthropic. This 32-byte, shown-once value is the endpoint's signing secret.